Race weekend is close, and a marathon timing company has two setups letting Claude read results: one on Kubernetes, and one on a lone Docker Compose machine that volunteers' coordinators rely on all day. The release is verified and prepared, and the engineer asks how to switch over.

Applying an MCP tunnel upgrade in Claude Enterprise differs between the two. On Kubernetes, the engineer uses the new release's chart version and digest, and records both, because later changes to that install need them. For a single Docker Compose host that has to keep serving, the choice is the procedure for applying the change with no gap rather than the regular one. A host that can tolerate an interruption uses the regular way of applying the change. After either, the engineer tests the tunnel with a tool call.